Two kinds of projects can call Claude Opus 5.6 on Claude Models on Google Cloud (Google managed) without being refused over data retention. One kind has turned on data sharing, the setting that opens prompts and responses for that model to Anthropic. The other kind has approval to use the model with zero data retention. A project in neither group gets HTTP status 403, and the error message includes the words `requires data sharing`.